**What takes `/workspace` with it on Kubernetes**

Removing the wrong Kubernetes object costs you the `/workspace` volume of a self-hosted Claude Managed Agents sandbox. The volume follows the `sandbox` object on GKE. On any other Kubernetes cluster it follows the `sandboxclaim` and `sandbox` objects. Leave those alone when stopping a sandbox and delete just the pod, knowing that a replacement pod may come up afterward. With the pod's name in `POD` and the sandbox's name in `SANDBOX`, run:

```bash
kubectl -n cma delete pod "${POD:-${SANDBOX:?}}" --grace-period=1
```